Live-preview events in Claude Managed Agents, namely `event_start` and `event_delta`, differ from persisted events in two ways. They appear only on the stream, and they carry only the `id` of the event that they preview. Persisted events, by contrast, all include three fields: `id`, `type` and `processed_at`, the last being an ISO 8601 timestamp set when the event finishes processing.